Skill 8 (Integration and Synthesis) in the scientific-problem-selection skill of the Bio-Research plugin defines two of the elements in a research project's story. Iteration is a loop, written as "we wondered X → did Y → found Z → interpreted as W". The new idea or approach is the researcher's angle, which is one of perturbation, measurement or theory, and which is either logic or technology.